Hana maintains a Rust command-line assistant for a game studio's build team. She has started hand-writing code that launches a tool server as a subprocess and exchanges protocol messages over its standard input and output, and the plumbing keeps growing.

Since the tool server speaks the Model Context Protocol (MCP), she can drop that code and use the `rmcp` crate. `rmcp` is the Rust MCP SDK, kept in the GitHub repository modelcontextprotocol/rust-sdk. It provides the child-process stdio transport, which is how an MCP client reaches a server running as its child process.

The Rust version of the tutorial "Build an MCP client" (docs version 2026-07-28) uses `rmcp` 3.4 with the features `client`, `transport-io` and `transport-child-process`, and imports the transport like this:

```rust
use rmcp::transport::TokioChildProcess;
```